Any difference between a Microsoft Entra token and the values stored at Anthropic for its issuer or audience breaks the exchange for a Claude API access token. For v2.0 tokens, the federation issuer should hold `https://login.microsoftonline.com/<TENANT_ID>/v2.0` in `issuer_url`, and the federation rule should hold the audience app registration's client ID in `audience`. Decode a token from the Azure workload and check both against it: the first must be identical to the `iss` claim, the second to the `aud` claim.